**Second progress update: resend what the first one said?**

*My first update reported a failure in `test_login`. Now `test_signup` has failed too. List both?*

List only `test_signup`. For async tools on the Claude Messages API, a progress update is a late `tool_result` that keeps `status: "running"`. The job ID is the one thing it repeats from earlier results. Everything else in `content` is output you haven't sent yet, together with a statement that the work is still running:

```json
{
  "type": "tool_result",
  "tool_use_id": "toolu_01",
  "content": "Job 12 is still running: 190 of 228 tests done so far. FAILED test_signup",
  "status": "running"
}
```

Track in your application how much of the job's output has already gone out, so that each update starts where the last one stopped.